Claude artifacts, the outputs a user creates with Claude, are private until the user shares them. For designs, decks and docs, which are paid-plan experiences, the user can add people by name or email and choose what each person can do: view, comment or edit. Docs offer only view and edit. Another option is to share a link with everyone in the organization. Anyone an artifact is shared with needs a Claude account to open it, and sharing is changed on desktop or web.